**Add to more workspaces (Claude app in Slack)**

**Add to more workspaces** is the Slack setting used to extend the Claude app in Slack to further workspaces after it has first been installed. To reach it, open the Slack management workspace and follow **Integrations > Installed apps > Add to more workspaces**. From there, turn on every workspace that should have the Claude app.